**We need more throughput for Claude in Microsoft Foundry before a product demo. Do I ask Anthropic to raise the limit?**

Take the request to Azure. For Claude in Microsoft Foundry, rate limit increases are requested through the Azure portal or through Azure support.

The usual sign that you need one is the `429 Too Many Requests` error, which Foundry returns once you exceed your rate limit. Keep exponential backoff and retry logic in your application to handle those responses. To see your usage and error rates before you ask, use Azure Monitor, since Foundry responses do not carry Anthropic's standard `anthropic-ratelimit-*` token headers.